# Worked example: a gateway that validates Entra tokens from the Claude Office add-in

An admin runs an LLM gateway and wants the Claude Office add-in to authenticate to it with Microsoft Entra tokens, using the manifest keys `entra_scope` and `gateway_auth_source=entra`. The tenant is in the commercial cloud, and one app acts as both client and resource. The procedure follows the claude-for-msft-365-install plugin in anthropics/financial-services.

**Exposing the API.** In the app registration the admin opens Expose an API, sets the Application ID URI to `api://<app-guid>`, and adds a scope named `access_as_user` with admin consent enabled. Under API permissions → My APIs, the admin adds that scope as a delegated permission, which here means the app to itself, and then grants admin consent for the tenant.

**Choosing the token version.** Because Expose an API is in use, the app Manifest needs this setting:

```json
"accessTokenAcceptedVersion": 2
```

Without it, Entra issues v1.0 access tokens, whose `iss` lacks `/v2.0` and which carry no `preferred_username`. Most JWT middleware rejects such tokens by default.

**Configuring the gateway.** The add-in sends the access token as `Authorization: Bearer`, and the gateway checks it against these values:

| Item | Meaning | Expected value |
|---|---|---|
| `iss` | issuer | `https://login.microsoftonline.com/<tenant-id>/v2.0` |
| `aud` | audience | `api://<app-guid>`, the Application ID URI |
| `scp` | scopes | the exposed scopes, space-separated |
| JWKS | signing keys | `https://login.microsoftonline.com/<tenant-id>/discovery/v2.0/keys` |

With a single exposed scope, `scp` holds `access_as_user`.